Dana, an administrator at an architecture firm, built a restricted set of permissions for the interns, left web search out of it, and assigned it to the interns' group. The next morning an intern's access hadn't changed at all.

The thing to check is the intern's own member role. On Claude Enterprise plans, custom roles only affect members whose role is set to "Custom." A member who has the User, Admin or Owner role gets permissions directly from that role, not from custom roles, so assigning a custom role to their group does nothing for them. Dana's intern was still a User. Once she changes the intern's role to "Custom," access is governed entirely by the custom roles assigned to the intern's groups. The same holds for any Admin or Owner in that group, who keeps the permissions of that role.